**My enum for organization roles has just `admin`, `developer` and `user`. Does that cover what the user list can return?**

It misses six values. On the Claude API's beta List Users endpoint, `GET /v1/organizations/users`, each user's `role` field has the type `BetaOrganizationRole`, which has nine possible values:

- `admin`
- `billing`
- `claude_code_user`
- `developer`
- `managed`
- `membership_admin`
- `owner`
- `primary_owner`
- `user`

Extend the enum to all nine. The `roles[]` filter on the same endpoint accepts only five of them for a given organization type. Console and API organizations accept `user`, `developer`, `billing`, `admin` and `claude_code_user`, while Claude Enterprise organizations accept `user`, `owner`, `primary_owner`, `membership_admin` and `managed`.